Anthropic's guide "The AI investment firm" has a chapter on risk management in the middle office. That chapter reports that risk teams are building agents that keep context from one day to the next. In the guide's account, a typical agent of this kind works with the risk managers on the firm's data and helps them explain each day's changes in risk across asset classes.